A landscaping firm prices jobs in a desktop estimating program full of small numeric fields. The firm's developer is starting from scratch and wants Claude to click, type, and move through a dozen fields without a round trip for each one.

The computer use tool fits whole-desktop work like this. It left beta on the Claude API on August 19, 2026, as the `computer_toolset_20260801` toolset, and requests needed no beta header. The toolset brought batch actions, meaning several actions in one turn, which addresses the round trips. It had `zoom` enabled by default, so there is nothing to switch on. Configuration was per member of the toolset, through `configs`.

The developer adds the toolset to the request's `tools` and writes a handler that can carry out several actions from one turn. The release covered Claude Fable 5, Claude Mythos 5, Claude Opus 5, Claude Sonnet 5, and Claude Opus 4.8.